**`containerEnv`, Codespaces secrets and workload identity for Claude Code**

`containerEnv` is a `devcontainer.json` setting that passes environment variables into a dev container, and it is one way to hand cloud credentials to Claude Code running there. A Codespaces secret and your cloud's workload identity are the other two options. They apply when Claude Code uses Amazon Bedrock, Google Cloud's Agent Platform or Microsoft Foundry as its provider. Use one of them in place of mounting credential files from the host into the container.